Over time, a developer of a recipe scaling app collected defensive lines in the prompt. Whenever an older model miscalculated a flour quantity, another reminder was appended, and "re-verify before responding" now closes the prompt. After the upgrade to Claude Opus 5, the developer asks whether these lines still earn their place.

They do not. Claude Opus 5 catches and fixes its own mistakes well without prompting. Telling it to "double-check your answer" or to "re-verify before responding" asks for a re-check it already performs. Such instructions compound with the model's own behavior, so they add cost without improving results. The change is a deletion: the developer drops the re-check lines and keeps the instructions that describe the conversion task itself.